**Worked example: captioning 250,000 images with message batches**

A retailer wants a short description for each of 250,000 product photos, written by `claude-opus-5-6`. Nobody needs the text immediately, so the team picks the Claude Message Batches API, which handles Messages API requests asynchronously. Vision is among the Messages API features that batches support, along with tools and caching, so image inputs are no obstacle.

**Splitting the job.** A batch is capped at 100,000 requests or 256 MB. By count alone, 250,000 requests need three batches, such as 100,000, 100,000 and 50,000. The team also checks each group against 256 MB and splits further where a group would exceed it.

**Labelling requests.** In the TypeScript SDK (`@anthropic-ai/sdk`), each group goes to `client.messages.batches.create({ requests: [...] })`. An entry pairs a `custom_id` with `params`, the Messages API parameters such as `model`, `max_tokens` and `messages`. The team uses the product number as the label, for instance `custom_id: "product-1042"`, and saves the `id` of every batch object returned.

**Collecting captions.** After a batch ends, its results are iterated, and each one carries the `custom_id` of its request. With `client` as an `Anthropic` instance and `messageBatch` as one created batch:

```typescript
const captions = new Map<string, string>();

for await (const result of await client.messages.batches.results(messageBatch.id)) {
  if (result.result.type !== "succeeded") continue;
  let text = "";
  for (const block of result.result.message.content) {
    if (block.type === "text") text += block.text;
  }
  captions.set(result.custom_id, text);
}
```

The reply lives at `result.result.message`, and only its text blocks are joined. Products missing from `captions` afterwards are the ones whose requests did not succeed.